**`sha256` verification of plugin archives (Claude Desktop on 3P)**

The `sha256` listed for each archive in an HTTPS-hosted plugin marketplace is checked before Claude Desktop unpacks the archive. An archive that fails this digest check, or fails to download, isn't installed. The other plugins in the marketplace stay available, and a device that already has the affected plugin keeps its earlier version. Versions before Claude Desktop 19.39161.0 differ: a single failed archive means nothing from that fetch installs, and the app retries on the next sync.